Choosing a target for a product metric means answering five questions. What is the value now, measured reliably enough to serve as a baseline? What do comparable products reach? Which way is the metric already trending? How much is being invested, given that a larger bet justifies a more ambitious number? How confident is the team that it will get there? These correspond to baseline, benchmark, trajectory, effort and confidence, the inputs listed by the metrics-review skill of Anthropic's product-management plugin, which requires the baseline to be in place first.